Priya runs platform engineering at a logistics company. Her deploy pipeline trades its own OIDC identity for an Anthropic access token, and she wants to adjust one setting of that arrangement without rebuilding it.

The arrangement is a workload identity federation rule, and the Claude API changes it through the Update Federation Rule endpoint, `POST /v1/organizations/federation_rules/{federation_rule_id}`. The update is partial, so she sends the fields she wants to change. The path parameter `federation_rule_id` is the ID of the rule, and the response is the `FederationRule` object. Below, `$OAUTH_TOKEN` holds an OAuth access token with the `org:admin` scope, because Admin API keys are not accepted:

```bash
curl https://api.anthropic.com/v1/organizations/federation_rules/$FEDERATION_RULE_ID \
    -H 'Content-Type: application/json' \
    -H 'anthropic-version: 2026-10-21' \
    -H "Authorization: Bearer $OAUTH_TOKEN" \
    -d '{"description": "Production deploy pipeline"}'
```